**Two platform-specific changes for Claude Code users**

A Linux user who presses Ctrl+V when clipboard images can't be read is told which package to install, `xclip` or `wl-clipboard`. A Windows user whose machine has 6 or more CPUs gets quicker searches of large local folders through parallel folder walking, and a search that reaches its time limit reports the results gathered so far. The Windows change is to the Glob tool, and both came in Claude Code 2.1.332.